`insert_line` sets the position for the `insert` command of the Claude API's text editor tool (`text_editor_20250728`). The application places `insert_text` after that line in the file at `path`, and a value of `0` means the beginning of the file. This `tool_use.input` adds text at the very top:

```json
{"command": "insert", "path": "notes.md", "insert_line": 0, "insert_text": "# Release notes\n"}
```